**Does Anthropic's business development team need a dedicated skill for every task, say picking webinar invitees?**

No, a plain prompt sometimes does the job. In his August 2026 article, John Albert, a business development rep at Anthropic, recounts an account executive asking him to find accounts in that executive's book that would be interested in an upcoming Claude Code for Data Engineering webinar. Albert had no skill for that request and found that a prompt was enough. Claude checked usage data and CRM history across the book, scored each account against the team's ideal customer profile (ICP), and flagged the best-fitting accounts together with contacts worth inviting.